**Q: I asked for three results from the summary-indexed search in the Claude RAG cookbook and got one. Shouldn't `k=3` always give me three?**

`k` is a maximum, not a guarantee. In the Claude Cookbook retrieval augmented generation (RAG) guide, published July 2, 2024, the Python method `SummaryIndexedVectorDB.search(query, k=3, similarity_threshold=0.75)` scores chunks by dot product with the query embedding and sorts them in descending order. A chunk is kept only if its similarity is at least the threshold, so fewer than `k` results can come back.

```python
similarities = np.dot(self.embeddings, query_embedding)
top_indices = np.argsort(similarities)[::-1]
top_examples = []
for idx in top_indices:
    if similarities[idx] >= similarity_threshold:
        example = {
            "metadata": self.metadata[idx],
            "similarity": similarities[idx],
        }
        top_examples.append(example)
        if len(top_examples) >= k:
            break
```

Each result is a dict with `metadata` and `similarity` keys.